# Troubleshooting: behavior that changed in Claude Code 2.1.334

Each symptom below traces to a deliberate change in Claude Code 2.1.334 (December 1, 2026).

**Claude receives an error about a hook's rewrite.** This release changed managed `PostToolUse` hooks. If a tool can't use the rewrite that a hook returns, Claude gets an error stating that. Have the hook return the tool's own output shape, and the rewrite is kept.

**Grep lists files it never showed before.** The release made Grep apply fewer ignore files in some sessions. Files that those ignore files used to hide can therefore turn up in results.

**VS Code sent a file path although nobody clicked in the file.** The extension was changed to include the open file's path with the next message right after VS Code starts or reloads. Earlier, that happened only after a click in the file. The `claudeCode.attachOpenFile` setting turns it off.

**Some scheduled tasks stayed on after a GitHub account was unlinked.** In Claude Code on the web, unlinking stopped turning off members' own scheduled tasks on that account's repositories. Tasks that run under Claude's agent identity are the exception, and unlinking still turns those off.

**Claude in Slack posts a notice and no answer.** The release removed the remaining answers of the earlier Claude in Slack app in workspaces that are not connected to Claude Tag. The removal covered Pro and Max accounts as well, and most people in such workspaces get a notice in place of an answer.